The commercial-legal plugin in Anthropic's claude-for-legal repository keeps its matter data in one directory tree:

```
~/.claude/plugins/config/claude-for-legal/commercial-legal/
├── CLAUDE.md
└── matters/
    ├── <slug>/
    └── _archived/
        └── <slug>/
```

`CLAUDE.md` at the top is the practice-level practice profile. Under `matters/`, each matter has a folder named by its slug, a short identifier. Closed matters sit in `_archived/<slug>/`, where they are readable but not active.